The Analytics API in Claude for Government lets an organization bring its usage and cost data into its own tools. An admin enables it by turning it on under Settings > Config. The API is in beta, as announced in Anthropic's Claude changelog on Dec 17, 2026, alongside the usage and estimated spend views for Organization Owners.